**Unlimited reading, short report, evidence attached**

A delegated researcher in Claude Managed Agents (beta) can read widely in its own context window, yet what it sends back should stay on topic, be brief and be checkable by the lead that verifies it. Three instructions cover this: answer only what was asked, read as much as necessary, and cite a location for every claim. The example worker, running on `claude-haiku-5-5`, receives them as this text:

```text
Answer exactly the question you are given. Search and read as much as you need, then report concise findings with a source URL or file path for every claim.
```

That text is the worker's `system` prompt.